**`ANTHROPIC_LIVE=1` in anthropic-sdk-typescript**

`ANTHROPIC_LIVE=1` is the setting that enables the tests in anthropics/anthropic-sdk-typescript that call a real endpoint. Unless it is set, those tests are skipped. One example of such a test is `packages/google-cloud-sdk/tests/live.test.ts`. The other tests in the repository, which holds the official TypeScript SDK for the Claude API, talk to the mock server, a mocked `fetch` or recorded fixtures.